On his laptop, a developer is testing a podcast show-notes generator written in Ruby on Claude Managed Agents. The secret key is pasted into line three of the script, and he blanks it out by hand before every commit.

The `anthropic` gem makes that habit unnecessary. Called with no arguments, its constructor finds credentials in the environment:

```ruby
require "anthropic"

client = Anthropic::Client.new
```

It can use the `ANTHROPIC_API_KEY` variable, the `ANTHROPIC_AUTH_TOKEN` variable, or a profile created by signing in with the `ant` CLI command `ant auth login`. This argument-free form is the preferred one for local development, and API keys should not be hardcoded, so he deletes the pasted key and exports `ANTHROPIC_API_KEY` in his shell.

The profile option carries a warning: through at least gem version 2.22.0, the Ruby client never renews an `ant auth login` sign-in.